**Code review: a script that turns off the storage control**

A teammate submitted this script for the Claude API's beta Update Google-Managed Project Data Controls endpoint, which manages key and bucket settings for Claude on Google Cloud's Agent Platform:

```bash
curl https://api.anthropic.com/v1/organizations/providers/google/projects/$PROJECT_ID/data_controls \
    -H 'Content-Type: application/json' \
    -H "Authorization: Bearer $ANTHROPIC_API_KEY" \
    -d '{"storage": {"type": "disabled"}}'
```

**Comment 1.** `$PROJECT_ID` suggests the wrong identifier. The path takes the project number, for example `123456789012`, so rename the variable and change its value.

**Comment 2.** Two headers from the reference call are missing: `anthropic-version: 2026-10-21` and `anthropic-beta: google-managed-data-controls-2026-09-01`. Add both beside `Content-Type: application/json`.

**Comment 3.** The body is right. The JSON after `-d` is where `cmek`, `storage` or both belong, and omitting `cmek` keeps the encryption key control unchanged. Be aware that `"type": "disabled"` removes every region's bucket.

The revised version:

```bash
curl https://api.anthropic.com/v1/organizations/providers/google/projects/$PROJECT_NUMBER/data_controls \
    -H 'Content-Type: application/json' \
    -H 'anthropic-version: 2026-10-21' \
    -H 'anthropic-beta: google-managed-data-controls-2026-09-01' \
    -H "Authorization: Bearer $ANTHROPIC_API_KEY" \
    -d '{"storage": {"type": "disabled"}}'
```

**Comment 4.** Have the script inspect the result. A 200 response is an object with `type` set to `"google_managed_project_data_controls"`, alongside `cmek`, `project_number`, `storage` and `updated_at`. Inside `storage`, the sample response shows a `type` of `"disabled"` and a `retired_buckets` array, where each item lists `bucket_name`, `expires_at`, `project_number` and a `region` like `"us"`. Print those fields so that the operator can see them.